**Q: I'm browsing Anthropic's anthropics/financial-services repo on GitHub. Does anything in there check an equity research initiation report before it goes out?**

A: Yes. The equity-research vertical plugin has a skill called initiating-coverage, and that skill includes a file at `assets/quality-checklist.md` titled "Quality Control Checklist for Initiation Reports". Its opening instruction reads: "Before delivering an initiation report, verify all items below are complete." Claude is therefore meant to confirm every item first and hand over the report afterward. The items cover minimum length, the deliverable files, charts and tables, page 1 layout, report structure, formatting, citations and hyperlinks. The full path in the repository is `plugins/vertical-plugins/equity-research/skills/initiating-coverage/assets/quality-checklist.md`.